**How a newly connected client learns the available templates**

As soon as a client connects over WebSocket, the server in the Claude Agent SDK email-agent demo tells it which action templates are available. Templates are the reusable definitions behind the demo's one-click actions, such as a payment reminder tailored to one customer. Under the demo's Actions Specification (v2), the list arrives as an `ActionTemplate[]` array in the `templates` field, with no `sessionId` in the message. The message that does this job has the type `action_templates`.

```typescript
// Send available templates (on connection)
{ type: "action_templates", templates: ActionTemplate[] }
```